**My agent needs to work with spreadsheets and slide decks. Do I have to write that expertise myself?**

No. Claude Managed Agents (beta) offers pre-built Anthropic skills for common document tasks: PowerPoint, Excel, Word, and PDF. A skill is a reusable resource of domain expertise that the agent uses automatically when relevant. You reference the pre-built ones by name: `pptx`, `xlsx`, `docx`, or `pdf`. The name goes in the `skill_id` field, with `type` set to `"anthropic"`.

With the TypeScript SDK:

```ts
const agent = await client.beta.agents.create({
  name: "Financial Agent",
  model: "claude-opus-5-6",
  system: "You are a financial analysis agent.",
  skills: [
    { type: "anthropic", skill_id: "xlsx" },
    { type: "anthropic", skill_id: "pptx" },
  ],
});
```

That agent has both the Excel skill and the PowerPoint skill attached.